**Troubleshooting: small tickets come back slowly and with too much text on Claude Fable 5**

**What you see.** A coding agent on Claude Fable 5 handles routine tickets, such as renaming a setting, at `xhigh` effort. Every ticket gets done, but later than expected. The pull request (PR) descriptions are heavily structured, root causes are explained at length, alternatives are surveyed and then dropped, and code comments narrate what the next line does.

**Why it happens.** Effort controls the trade-off between intelligence, latency and cost. At higher settings Claude Fable 5 often shows excellent verification, sophisticated reasoning and its most rigorous output. On routine work, those same settings can lead it to gather context and deliberate past what the task requires. The extra writing is related: without steering, Claude Fable 5 can elaborate beyond the task, especially at higher effort.

**Fix for the delay.** Reduce effort. A task that completes but takes longer than necessary is a reason to do so, and so is wanting a quicker, more interactive working style.

**Fix for the text.** Add a short brevity instruction, which is as effective as naming each pattern:

```text
Lead with the outcome. Your first sentence after finishing should answer "what happened" or "what did you find": the thing the user would ask for if they said "just give me the TLDR." Supporting detail and reasoning come after. Being readable and being concise are different things, and readability matters more.
```

**Include the second half.** The instruction should also say how to be short. Output shrinks by leaving out details that would not change the reader's next move. It should not shrink by turning into fragments, abbreviations, arrow chains or jargon.